**Chatty question, sorry! Our support bot doesn't summarize the whole conversation. It summarizes only the latest twenty turns and throws away everything before that. Is that a risky pattern with preserved thinking on Claude Haiku 5.5?**

It's fine, with one condition. Under the Claude API's preserved-thinking check, which validates each replayed `thinking` block against the history that preceded it, "summarize the last N turns and drop the rest" counts as simple compaction. That is the recommended client-side shape: a summary sent as a plain user message, followed by the new user turn.

The condition is that nothing older than the summary gets replayed verbatim. If your bot resends the opening exchange word for word ahead of the summary, for example, the scheme no longer qualifies as simple compaction.